An engineer at an online pharmacy rolls out checkout changes behind feature flags and tests them with experiments in Amplitude. He is curious whether dashboards, flags and experiments have tools of their own once Amplitude is linked to Claude.

The Amplitude connector for Claude includes seven tools whose names begin with `use_`:

```
use_amp_ai_visibility
use_amp_dashboards
use_amp_experiments
use_amp_flags
use_amp_notebooks
use_amp_skill
use_amplitude_ai_feedback
```

The three things he asked about appear by name in `use_amp_dashboards`, `use_amp_experiments` and `use_amp_flags`. This lines up with the Claude marketplace listing, which says that users can search, analyze and query dashboards, experiments and feature flags, along with charts and metrics, directly from their AI interface. Six of the seven names start with `use_amp_`, and only `use_amplitude_ai_feedback` spells out the full product name.